**Q: How can my PHP code tell that a Claude Managed Agents tool call is held up for my decision? Is it only a thing for built-in tools, or MCP ones too?**

Look at `evaluatedPermission` on the tool event. When an `agent.tool_use` or an `agent.mcp_tool_use` event has `$event->evaluatedPermission === 'ask'`, that call is paused until your client decides, so MCP tool calls are covered as well:

```php
if (in_array($event->type, ['agent.tool_use', 'agent.mcp_tool_use'], true)
    && $event->evaluatedPermission === 'ask') {
    // paused: send a tool confirmation for $event->id
}
```

Two permission policies lead there. One is `always_ask`. The other is `auto`, in cases where it reaches no determination about the call. An agent configured with `auto` therefore still needs this check in its PHP SDK event loop.